**Q: Coming from another API client, I usually keep a cursor and fetch page after page by hand. What's the equivalent pattern for Claude API lists in PHP?**

You can drop that pattern. The Claude API does split the results of its list methods into pages, but the Anthropic PHP SDK attaches an auto-paginating iterator to every list response. The iterator requests the following pages for you while you loop, so you never ask for the next page yourself.

```php
$client = new Client();

$page = $client->beta->messages->batches->list(limit: 20);

foreach ($page->pagingEachItem() as $item) {
    echo $item->id, PHP_EOL;
}
```

This example uses the beta message batches list method. One ordinary `foreach` covers the current page and every page after it.